# The Prospect Skill in the Apollo Plugin

The Apollo plugin is a partner-built plugin for Claude Code and Cowork, kept in the GitHub repository anthropics/knowledge-work-plugins. One of its skills, prospect, turns a plain-English description of an ideal customer profile (ICP) into a list of sales leads. An ICP describes the kind of buyer a seller wants to reach, such as a role, an industry and a company size. The skill calls itself a "Full ICP-to-leads pipeline," and its output is a ranked table of enriched decision-maker leads with emails and phone numbers.

The skill is user-invocable. A user types `/apollo:prospect` followed by the description, which the skill receives as `$ARGUMENTS`:

```
/apollo:prospect VP of Engineering at Series B+ SaaS companies in the US, 200-1000 employees
```

From that line, the skill works through seven steps in order: it parses the ICP, searches for companies, enriches the top companies, finds decision makers, enriches the top leads, presents the lead table, and offers next actions.

Parsing comes with a condition. When the description is vague, the skill directs Claude to ask one or two clarifying questions before going further. The least it needs is a title or role, together with either an industry or a company size.

The sixth step shows the result as a ranked table with nine columns: #, Name, Title, Company, Employees, Revenue, Email, Phone and ICP Fit. Under the table sits a one-line summary in the form "Found X leads across Y companies. Z credits consumed."